**`environment.yaml`: the one resource the Managed Agents TypeScript MCP server creates**

`environment.yaml` defines the environment that sessions boot from, and it is the only resource created by the Claude Managed Agents TypeScript MCP server quickstart in anthropics/claude-quickstarts. The quickstart makes no agents: it has no `agents/` directory and no `setup.sh`, since the server drives agents already present in the workspace. When the workspace has none yet, the first step is to run this in a sibling quickstart such as `../slack` or `../chat-sdk`:

```bash
./agents/setup.sh
```